To set who must approve a GitHub pull request based on what Claude's review found, a team uses a Claude Approvals policy file. The file is needed because Code Review, Claude's pull request review feature on Team and Enterprise plans, makes no approval decision on its own. Its reviews report findings, but they don't approve a pull request and they don't block one.